Safe removal of a Claude Managed Agents session depends on two separate questions. Is the session still reported as running? The client finds out by reading `status` from `sessions.retrieve()` and proceeds only when the value is not `running`. Has every workflow run ended? This matters because an open run can produce a 400 on an `idle` session, and because a successful archive terminates the run. Only when both answers are favorable should the client call `sessions.delete()` or `sessions.archive()`.